Responsible for six sites at once, a safety manager wants to know where this week's worst dangers are without opening six dashboards. Presien's /loop platform lets her ask directly: "Where are my highest risk activities across all sites this week and what should I do about it?" Behind that query, Claude connects through MCP servers to the site data Presien stores, including detection events from machine-mounted computer vision, telemetry, safety policies and regulations. The same connection works without a question. When /loop identifies a cluster of high-risk detections on a site, Claude pulls the relevant events, cross-references them against the company's documentation and determines what action is needed, as Anthropic's case study of Presien describes.